**Q: Swapping the model name should be all it takes to resend a refused Claude request elsewhere, right? Same body, new `model`?**

Not always. Passing a refused request to a fallback model, meaning a second model that takes over, can require edits to the request. Anthropic's fallback models reference for Claude Platform describes what to change.

Fast mode is one example. In a retry you write yourself, delete `speed` to run at standard speed, and keep it only where you have fast mode on the fallback model. Cloud platforms add their own rules. On Claude Models on Google Cloud (Google managed), a standard-speed request carrying the `fast-mode-2026-02-01` beta returns a 400 error. On Microsoft Foundry, each fallback should name a deployment of a different model, without `-fast`.